A Zoom account administrator has been asked by her engineering team to register an app so that their scripts can manage meetings, users and reports without anyone logging in. The Zoom plugin for Claude spells out the steps in its guide "Backend Automation with Server-to-Server OAuth". The app is configured in the Zoom Marketplace with the app type Server-to-Server OAuth. It needs three scopes, the permissions that its API calls rely on:

- `meeting:write:admin`
- `user:write:admin`
- `report:read:admin`

She then collects three credentials and hands them to the engineers: the Account ID, the Client ID and the Client Secret. The service uses all three when it requests an access token. For more on this flow, the guide points to `oauth/concepts/oauth-flows.md#server-to-server-s2s-oauth`.